A developer at a construction company's subsidiary is building a security review tool for Claude Enterprise and asks her organization owner for a read-only key covering members, plugins and connectors across all of the company's linked organizations. The owner can't select the scope she named.

That scope is `read:org_audit`, the read-only audit scope on an Enterprise Admin API key, and two limits apply to it. First, only the primary owner can create a key with it. An organization owner can select just Compliance API scopes, and only on a key for their own organization, so the request has to go to the primary owner. Second, a new key with `read:org_audit` reaches only the organization it is created in, even when other organizations are linked under the same parent organization. She should tell the primary owner which organization the key is for.